Hoping to plan next quarter's work, a product manager at a small startup wonders whether watching Anthropic's public code on GitHub could give her an early look at a model before its release. She has noticed that anthropics/claude-code-playground has a folder for demos shown at model launches, and she asks an engineer whether unreleased models ever turn up there.

The engineer tells her they do not. Entries in the `launch-demos/` directory are added on or after a model's launch day, and they only ever reference publicly available models. The directory offers no preview of anything unannounced.

The wording "on or after" matters for timing too. An entry may arrive later than the launch itself, so a demo she saw on launch day might not be in `launch-demos/` that same day.